The ID `claude-haiku-5-5` has a single form on the Claude API. It is fixed, carries no date suffix, and has no separate alias, so there is no dated variant to choose. It takes the place of both names that Claude Haiku 4.5 had on the Claude API, `claude-haiku-4-5-20251001` and `claude-haiku-4-5`. A Messages API request to Claude Haiku 5.5 puts it in the `model` field:

```json
{
  "model": "claude-haiku-5-5",
  "max_tokens": 16000,
  "messages": [{ "role": "user", "content": "Summarize this ticket." }]
}
```